Two licenses apply inside one directory of Anthropic's claude-quickstarts repository. Material taken from NVIDIA OpenShell keeps the Apache License 2.0, as the directory's `NOTICE` file records, while the directory itself follows the MIT license that covers the rest of the repository. This arrangement belongs to openshell-policy, the reference implementation that proves each agent's sandbox policy against a signed ceiling on network access.